Developers who want Claude to aim for an overall amount of work across a turn of many tool calls need something wider than a single request's output limit. Each request in the loop gets its own `max_tokens` allowance, and the parameter therefore leaves the loop's total unbounded. This matters under interleaved thinking, the reasoning that Claude does between tool calls. The Claude Platform feature that supplies a target for the full turn is the task budget.